An operations engineer at a furniture retailer generates several listing drafts per product in a nightly job. She wants a blank draft to be flagged clearly, while the other drafts for that product are still produced.

The Python class `FlexibleOrchestrator` from the Claude Cookbook's orchestrator-workers recipe already behaves this way. In that pattern an orchestrator LLM plans subtasks and worker LLMs write the outputs. After extracting each worker's content, `process()` checks it:

```python
if not worker_content or not worker_content.strip():
    print(f"⚠️ Warning: Worker '{task_info['type']}' returned no content")
    worker_content = f"[Error: Worker '{task_info['type']}' failed to generate content]"
```

Missing content and whitespace-only content both trigger the check. No exception is raised; the placeholder is stored as that worker's `result` and the loop moves on to the next subtask. Because the error text sits where a draft would normally be, her job should look for results starting with `[Error: Worker` before publishing anything.